**New here. What are the actual routes for using Claude Fable 5.2 or Claude Opus 5.6, given their retention rule?**

Both are Covered Models, which require 30-day data retention unless your organization qualifies for zero data retention (ZDR) with them. You have three routes:

1. **30-day retention.** An organization with a legacy zero data retention (Legacy ZDR) arrangement enables it for an individual workspace.
2. **EFS ZDR.** Set up Enterprise Frontier Safeguards (EFS) if your organization qualifies. EFS ZDR is in beta, and protected health information (PHI) must never be sent to a workspace that uses EFS.
3. **Legacy ZDR.** This route has model-specific rules. Claude Opus 5.6 depends on your organization's eligibility, and Claude Fable 5.2 needs express authorization from Anthropic.